**The canonical `uuid` and the `org_` form**

`uuid`, returned by List organizations, is the canonical organization identifier in the Claude Compliance API, and it is a bare UUID. Most other Anthropic APIs identify organizations with the `org_`-prefixed form. The `organization_ids[]` filter accepts both. That filter is available when querying the Activity Feed, retrieving chats and messages, and listing remote sessions, so either identifier selects the organization on those calls.